Every spring, a farm cooperative's app builds a large planting table covering crops, fields and weeks. It runs Claude Fable 5.1 at `max` effort, and the developer wants the extra thinking spent on getting the plan right, not on writing the table twice.

Anthropic's long-output note, appended to the end of the user message at `xhigh` or `max`, is aimed at such work: multi-section documents, large tables or datasets, and complete code files. Its first paragraph says that composing the whole output as reasoning and again as the reply doubles the turn's length with no better result. Its second paragraph redirects the reasoning:

```text
Instead, when the person has asked for a long or effort-intensive deliverable such as a multi-section document, a large table or dataset, or a complete code file, spend extra effort on understanding the request, checking the inputs the answer depends on, settling the structure and other difficult decisions, and otherwise using the reasoning space to reason and the output space to write an output. Usually it is not needed to draft an output multiple times.
```

For the cooperative, that means checking field data and settling columns before any rows are written.